**Just created a scheduled deployment in Claude Managed Agents. How can I check that my cron expression does what I meant, without waiting a week?**

Read the response to your create call. In the Managed Agents beta, the CreateDeployment response includes `schedule.upcoming_runs_at`, which lists the next fire times, the moments when the deployment will start a session. Compare them with the days and hours you intended. If they differ, look again at the `expression` and `timezone` in your `schedule` object.

Two other fields come back in the same response: `status` and `paused_reason`. Deployments can be paused and unpaused (`client.beta.deployments.pause` and `client.beta.deployments.unpause` in Python and TypeScript), so check those fields along with the upcoming times.